**Calmer wording, fewer excess tool calls**

Ordinary language such as "Use this tool when..." suits Claude Opus 4.5 and Claude Opus 4.6 better than aggressive wording like "CRITICAL: You MUST use this tool when...". The aggressive style was designed to push earlier models toward tools or skills that they used too rarely. Both Opus models respond more strongly to the system prompt than their predecessors did, so the same pressure might make them reach for tools or skills too often. This behavior is called overtriggering, and softening the prompt corrects it.